The list endpoint of the Models API, documented at https://platform.claude.com/docs/en/api/models/list, is where Claude Platform explains how to query a model's limits and capabilities from code. The Models API is part of the Claude API, so a running program can ask for this information instead of relying on a person to look it up. For Claude Sonnet 5.6 (`claude-sonnet-5-6`), the published limits are a 1M-token context window and 128K tokens of maximum output, and Anthropic points developers to the Models API for querying a model programmatically.